**Choosing a credential for creating a Managed Agents session with cURL**

You want to create a Claude Managed Agents (beta) session from a shell, perhaps to try out a self-hosted environment. The Claude API accepts more than one kind of credential for this request, so decide first which one you will use.

**Option A: an access token from Workload Identity Federation.** Federation lets a workload trade its own identity token for an access token. Two actions are involved:

1. Set up Workload Identity Federation with the default scope, `workspace:developer`.
2. Exchange your workload's identity token for an access token.

Store the result in the `ANTHROPIC_AUTH_TOKEN` environment variable and have the cURL request read it from there.

**Option B: another accepted credential.** A federated token is not mandatory. An API key is one of the other credentials that the API takes, so a developer who already holds a key can create sessions without configuring federation.

| Your situation | Reasonable choice |
| --- | --- |
| Your workload has an identity token and federation is set up | Exchange the identity token for an access token |
| You hold an API key and have no federation setup | Authenticate with the API key |

**If you pick option A, limit where the variable is set.** `ANTHROPIC_AUTH_TOKEN` takes precedence over your federation settings. Define it in the one shell that runs the cURL request and nowhere else. A value exported more widely, for example from a login profile, would be present in other shells where you intended the federation settings to apply, and it would win over them there.